A cell supervisor has grown tired of problem lists that flag a part nobody planned or made this month, when nothing about it is wrong.

The `daily-production-report` skill in Anthropic's Claude for Manufacturing plugin keeps such items off its exceptions list. A genuine one-sided record, such as a part in the item master with no plan and no production, a machine with no downtime, or a supplier with no purchase orders in the window, is Class 6 in the `data-consolidate` skill's mismatch classes: *report, do not alarm*. Claude is told to classify each candidate first. Class 6 records leave the list and every count of exceptions or problems, unless they carry `contradicted_by`. They appear in a separate "Checked, nothing wrong" block, one line each: *"in the item master, not planned and not produced this month."* The stated reason is that one false alarm makes a supervisor stop reading the rest.